**Platform availability of preserved thinking updates**

Preserved thinking, under which Claude keeps earlier thinking while the content before it is unchanged, has an append-only way to change tools or instructions. That capability is stable on each of these platforms:

- Claude API
- Amazon Bedrock
- Amazon Bedrock (bedrock-runtime)
- Claude Platform on AWS
- Claude Models on Google Cloud (Anthropic managed)
- Claude Models on Google Cloud (Google managed)
- Microsoft Foundry

It applies to models with preserved thinking, such as Claude Opus 5.6 and Claude Sonnet 5.6. Adding or removing a tool with a `tool_addition` or `tool_removal` block still takes the beta header for that case.